**Is `scope=email` enough on its own for logging users in with Claude? I'd like to keep the request as small as possible.**

No. For signing in with Claude (currently in beta), the ID token is returned only when `scope` includes `openid`, and the ID token is the only part of the token response that identifies the person. The `email` scope also needs `openid`, so sending it alone won't get you the address.

`scope` is a required parameter of the authorization request, and it holds one or more sign-in scopes. A small request that yields an ID token containing the email address uses this value:

```
openid email
```

If you only need to know who signed in, `openid` by itself is the minimum.